How many members does an Anthropic organization have? In Python, a count over the Claude Admin API's member list gives the full number even when the page size is small, because the SDK requests the next page whenever the current one runs out. The method is `client.beta.organization.users.list`, available in SDK releases from August 26, 2026 on. Its `limit` argument controls how many members each page holds and puts no cap on the overall result.

```python
total = sum(1 for _ in client.beta.organization.users.list(limit=10))
print(total)  # every member, not at most 10
```